The Patlytics connector for Claude can list two collections of patents tied to the signed-in user. One is the set of Workspace patents belonging to the user's organization, and the other is the user's Patent Vault. These listings are read-only, like the connector's semantic patent search, patent lookup and non-patent literature search.